**One history helper for strings, block lists and full Claude messages (Python)**

A tool-enabled Python application for Claude on Google Cloud's Vertex AI adds three kinds of input to its message history: plain strings, lists of blocks such as tool results, and whole response objects. Helpers like `add_assistant_message` and `add_user_message` can take all three when they unwrap whole responses and pass the other two through unchanged. The unwrapping depends on a type test against the Anthropic Python SDK's `Message` class.

```python
from anthropic.types import Message

def add_assistant_message(messages, message):
    assistant_message = {
        "role": "assistant",
        "content": message.content if isinstance(message, Message) else message
    }
    messages.append(assistant_message)
```